**The link check after a timed-out exchange**

The link check is the step that follows `invalid_grant` on a retried code exchange in Linked billing (Claude Platform OAuth, beta). It applies when the first exchange timed out but did reach `auth.claude.com`. The operator looks at whether the customer is linked, for example under **Linked customers** on the app's **Overview** tab in the Claude Console. If the customer isn't linked, the operator starts the flow again from the pushed authorization request.